**Choosing the next step after Claude Desktop refuses an SSH host key**

What Claude Desktop displays with a refused host key decides the next move. If the error text points to a specific command or setting, follow that instruction, on the condition that any key you trust has a fingerprint equal to the machine's own. Three situations call for checking the key from a terminal instead: the error contains no button, command or setting, Desktop rejects the key again, or Desktop displays the message `Couldn’t show the new key`.